**I'm trying to scope out some work and have never touched Zoom's Virtual Agent API. Is it a big API, or could I get my head around it fairly quickly?**

It is small. According to the Virtual Agent reference in the Zoom plugin for Claude, a partner-built plugin in anthropics/knowledge-work-plugins, the Zoom Virtual Agent API has 12 endpoint operations spread across 9 path templates. An operation is one HTTP method on one path, so a single path template can carry several operations, which is why the two counts differ. The operations fall under 2 tags, the groupings used in the OpenAPI document. Knowledge Management has 7 operations, covering articles and sync requests, and Report has 5.